**Choosing the OAuth app for connector sign-up**

The OAuth app for sign-up with Claude from a connector (beta) is chosen in the Claude Console by taking the first case that fits. If the developer's product already supports signing in with Claude, the developer opens that existing app and uses it for the connector. This stays true when a separate app exists for Linked billing. In any other case, the developer creates an app that is a confidential client.